**Which workspace ID does List Slack Channels take?**

A workspace returned by the Claude Tag API carries two identifiers: one prefixed `slws_` and one assigned by Slack. Listing the workspace's channels calls for Slack's identifier, so an audit loop over workspaces should not pass the `slws_` value. On this beta API for Claude Enterprise organizations, the right value is read from `Slack.WorkspaceID` in C# and Go, `slack.workspaceID` in PHP, `slack.workspaceId` in Java, and otherwise `slack.workspace_id`.